**Command anatomy: creating the `tunnel-connect` Secret for a Claude Enterprise MCP tunnel**

A connect token, which an Owner creates in claude.ai, reaches a Helm install through a Kubernetes Secret. Run this in bash or zsh:

```bash
kubectl create namespace mcp-tunnel
(
  printf 'Connect token: '; read -rs TOKEN; echo
  [ -n "$TOKEN" ] && printf %s "$TOKEN" |
    kubectl -n mcp-tunnel create secret generic tunnel-connect \
      --from-file=connect-token=/dev/stdin
)
```

**The first line** creates a dedicated namespace. When a removed install used that namespace, `kubectl` answers `AlreadyExists`. Treat the error as harmless only after `kubectl -n mcp-tunnel get secrets` shows no Secret of that install from before this step, because setup keeps a certificate authority (CA) that it finds there. With a leftover Secret, repeat the step under another install name, and delete `tunnel-connect` from the old namespace if this step created it.

**The prompt** takes the pasted token, and the test on `$TOKEN` stops an empty value from going further.

**The pipe** delivers the token on standard input, and `kubectl` stores it under the key `connect-token`. Success prints `secret/tunnel-connect created`.

The chart finds the Secret by name, through `tunnel.connectTokenSecret: tunnel-connect` in `values.yaml`. That file contains the tunnel ID, domain, and routes, and no token at all. The setup token is referenced the same way, with `certificates.setupTokenSecret: tunnel-setup`.

One value that does go into the file as plain text is a forward proxy's address, set as `HTTPS_PROXY` in both `setup.extraEnv` and `tunnel.client.extraEnv`. The pod spec and the Helm history keep that address, so it must carry no credentials. If the forward proxy demands them, prefer a rule that admits the stack without them.